**Daytona sandboxes for Claude Managed Agents**

Daytona sandboxes are a supported option for running tool execution in Claude Managed Agents. Anthropic's May 19, 2026 announcement describes them as full composable computers that are long-running and stateful. The same primitive can run a quick burst of work or an agent that works for hours. While a session runs, the sandbox stays accessible over SSH or an authenticated preview URL, or it can be paused and restored with full state preserved.